**Telling which organization a permission covers**

When a role's permission covers an organization, the Claude API identifies that organization by a UUID such as `3c4f5e6d-7a8b-49c0-9d1e-2f3a4b5c6d7e`. The UUID sits in the `organization_id` field of the permission's `resource` object. Because `resource` is a tagged union whose `type` decides which identifier fields are present, this variant is recognized by the tag `organization`:

```json
"resource": {
  "organization_id": "3c4f5e6d-7a8b-49c0-9d1e-2f3a4b5c6d7e",
  "type": "organization"
}
```

Claude Enterprise organizations, the only ones with access to the RBAC (role-based access control) Roles API, see this shape in List RBAC Role Permissions results.